A virtual assistant supports four clients: a small ad shop, a language teacher, a letting agent and a food blogger. She drafts material for all of them in Claude and would like a single way to hand it over as links.

Send, a Claude marketplace plugin that publishes HTML created in Claude as a sharable link, lists uses for each kind of client. According to the listing, agencies can develop graphics and layouts, company logos, slogans, advertising campaigns and press releases. Educators can produce handouts, study materials, quizzes, lesson plans and curricula. For real estate it names representation contracts, purchase agreements, closing statements, deeds and leases. Creators can write stories, articles, editorials, newsletters, online help documentation and blog entries.

A press release, a quiz, a lease and a blog entry, one per client, are therefore all uses that the listing describes.